# Decision guide: which way to customize a Claude for Legal plugin

The plugins in Anthropic's `claude-for-legal` repository are reference templates, meant to be tuned to how a team works. The right tool depends on what needs to change.

**The plugin is newly installed.** Run the cold-start interview, the first thing to run in any plugin and the customization mechanism itself. It asks how the practice works, reads seed documents and writes a practice profile that every other skill reads from. The README says that giving `/commercial-legal:cold-start-interview` five signed MSAs (master service agreements), a playbook and an escalation matrix makes the review skills noticeably sharper.

**One detail is wrong.** For a wrong escalation threshold, a new integration or a policy update, edit the profile directly. The file survives plugin updates and lives here:

```
~/.claude/plugins/config/claude-for-legal/<plugin>/CLAUDE.md
```

**The practice has shifted materially.** A new jurisdiction, a new contract lifecycle management system (CLM) or a new policy calls for a full re-interview with `/<plugin>:cold-start-interview`.

**The team uses different systems.** Point `.mcp.json` at the team's CLM, document management system, e-discovery platform, launch tracker or HR information system. If a connector isn't configured, the README says the skills fall back gracefully and do not silently do nothing.

**The wording or look is not the team's own.** Drop terminology, house style and branded templates into the plugin's `CLAUDE.md` and `references/`, where the skills pick them up.

**The procedure itself should differ.** Fork the skill. Each one is a markdown file under `skills/`, and its steps, gates and output format are all open to editing.